**`maxTokens:`, `model:` and `outputConfig:` in the Claude PHP SDK**

`maxTokens:` and `outputConfig:` are camelCase named arguments of `$client->messages->create()`, matching `max_tokens` and `output_config` in the HTTP request body. `model:` can be an ordinary string, for example `'claude-opus-5-6'` for Claude Opus 5.6. When the request uses structured outputs with a raw JSON schema, the value of `outputConfig:` is built from two classes: `Anthropic\Messages\OutputConfig` and `Anthropic\Messages\JSONOutputFormat`.

```php
use Anthropic\Messages\OutputConfig;
use Anthropic\Messages\JSONOutputFormat;

$message = $client->messages->create(
    maxTokens: 1024,
    messages: [['role' => 'user', 'content' => $emailText]],
    model: 'claude-opus-5-6',
    outputConfig: OutputConfig::with(format: JSONOutputFormat::with(schema: $schema)),
);
```

Here `$schema` is an associative array holding the JSON schema.